`nearest-airports` is part of the Amadeus Travel Builder plugin for Claude, made by Amadeus. It is for writing application code that calls the Amadeus Travel Builder APIs to turn a geographic coordinate, given as latitude and longitude, into the airports around it. The search radius is configurable up to 500 km, and results can be ranked by relevance.